**Documentation for a model to read: the API primer and llms.txt**

Claude Platform, which comprises the Claude API, its SDKs and its tools, sorts its additional resources into two groups. One group holds learning resources such as courses and code samples. The other holds resources for AI ingestion, meaning material in a format optimized for a language model to take in. This second group has two members.

The first is titled "API primer for Claude ingestion". It is a concise guide to the API, and its intended reader is Claude. Its address is https://platform.claude.com/docs/en/claude_api_primer.

The second is llms.txt, served at https://platform.claude.com/llms.txt. It is an index of the documentation, optimized for large language models (LLMs).

The two do different jobs. The primer is a guide, so it suits the case where Claude needs a short account of the API. The llms.txt file is an index, so it suits the case where a model needs to find its way around the documentation.

A learning resource makes a helpful contrast. The Claude Platform Glossary, at https://platform.claude.com/docs/en/about-claude/glossary, is also reference material: it explains key terms and concepts for working with Claude and language models. It is nevertheless grouped with the learning resources and is not one of the two AI ingestion resources. A developer who wants to understand a term would open the Glossary, and the same developer, wanting to brief Claude on the API, would reach for the primer.